**Getting Claude to stop chiming in on a thread or a channel**

If Claude Tag keeps replying in an active Slack thread where people want to talk among themselves, someone can write "stay quiet in this thread unless tagged," and Claude stops following that thread. When the aim is broader, so that Claude can neither read the channel nor post in it, the fix is to take it out of the channel by running this command there:

```
/remove @Claude
```